**LiveStreamClient (Zoom Video SDK for Web)**

`LiveStreamClient` is the feature client for live streaming in the Zoom Video SDK for Web. The API reference in the partner-built Zoom plugin (anthropics/knowledge-work-plugins) lists two methods for it. `startLiveStream` takes two parameters, `url` and `key`, and starts streaming. `stopLiveStream` takes no parameters and stops streaming. Each of the two returns `ExecutedResult`.

```
startLiveStream(url, key)  → ExecutedResult
stopLiveStream()           → ExecutedResult
```